**I just created a service account through the Anthropic TypeScript SDK. How do I put it into a workspace, and how would I check which ones it already belongs to?**

Workspace memberships are handled by a nested beta resource, `client.beta.organization.serviceAccounts.workspaces`. Call `add(serviceAccountID, { ...params })` to add a membership. It sends POST /v1/organizations/service_accounts/{service_account_id}/workspaces and returns a `BetaServiceAccountWorkspaceMember`. Call `list(serviceAccountID, { ...params })` to see existing memberships. It sends GET to the same path and returns a `BetaServiceAccountWorkspaceMembersPageCursor`.

```ts
const memberships = client.beta.organization.serviceAccounts.workspaces;

const member = await memberships.add(serviceAccountID, { ...addParams });
const page = await memberships.list(serviceAccountID, { ...listParams });
```

Both methods take the service account's ID as their first argument, followed by the params object.